Model choice does not restrict a developer who wants to give Claude reusable, on-demand workflows and domain knowledge. The feature that provides them, Agent Skills, is offered for all Claude models. An application can use Skills with `claude-opus-5-6`, `claude-sonnet-4-6` or `claude-haiku-4-5-20251001`, for instance. The limits worth checking before building are those of the product surface and cloud platform.